**Q: Someone told me they got me a Claude gift subscription back when those were being sold. In what form would it have reached me?**

There were two delivery options for Claude gift subscriptions purchased while they were still available: email delivery and a shareable link. If the buyer chose email delivery, the gift went straight to your inbox. If they chose the shareable link, the link went to the buyer, who then had to pass it along to you. Search your email first, and if you find nothing, ask the giver which option they picked. These options describe gifts bought earlier, since Claude gift subscriptions are currently unavailable to purchase.